Amara leads a two-person tools team at a nonprofit and has installed the partner-built Zoom plugin for Claude from Anthropic's anthropics/knowledge-work-plugins repository. She plans an invisible listener for board meetings and wants to know which parts of the plugin the job draws on.

The plugin's guide to RTMS (Real-Time Media Streams) bots lists three skills under "Skills Required", each tied to part of the flow.

- **zoom-rest-api** is for triggering the RTMS start. It is optional, because RTMS can also be started manually.
- **rtms** covers the WebSocket connection and media processing.
- **webhooks** covers receiving the `meeting.rtms_started` event.

If RTMS will be started by hand from the Zoom client, Amara can do without zoom-rest-api for the trigger. The other two are not marked optional. The webhook delivers the WebSocket URLs, and the bot's streams arrive over those connections.